**Shrinking a long site log without rewriting it**

Site supervisors chat with a construction-log assistant for the whole life of a building project. To keep threads manageable, the developer's code deletes the oldest messages and pastes in its own recap. On Claude Fable 5.2, those requests return a 400 error saying `The block is bound to a different conversation`.

Removing earlier messages fails the prefix check, which tests whether anything before a thinking block has changed since the model produced it. The check requires an append-only history.

Compaction on demand, a beta feature that Claude Fable 5.2 supports, fits this need. Send the `compact-2026-09-04` beta header, and the app decides when older turns get replaced with a summary, for example when a building phase closes. Like mid-conversation tool changes, it helps keep the history append-only. Confirm its availability on the platform you use before relying on it.